On a Saturday afternoon, a computer science student wants to see an AI agent run on his laptop before he commits to one for his final-year project. He knows TypeScript and would like the smallest working sample, not a framework tour.

The Hello World example for the Claude Agent SDK, in the `anthropics/claude-agent-sdk-demos` repository, fits that goal. It is a simple TypeScript program that shows how to create an autonomous agent that interacts with Claude. One command installs its five dependencies: the SDK package, `typescript`, `@types/node`, `tsx` and `zod`.

```bash
npm install @anthropic-ai/claude-agent-sdk typescript @types/node tsx zod
```

Before the first run, he sets `ANTHROPIC_API_KEY` as an environment variable and creates the required directories with `mkdir -p agent/custom_scripts`. He then starts the example through `tsx`:

```bash
npx tsx hello-world.ts
```